A developer at a property management firm, Kenji, wants to turn typed text into spoken audio for a Zoom Phone user and also add several audio items together. Two operation names look nearly identical, and he is unsure which does what.

The Audio Library tag of the Zoom Phone API has 6 operations, per the Phone reference in the Zoom plugin, a partner-built Claude plugin in anthropics/knowledge-work-plugins. Listing and creation happen under a user:

```
GET  /phone/users/{userId}/audios
POST /phone/users/{userId}/audios
POST /phone/users/{userId}/audios/batch
```

The GET lists audio items. The plain POST, `AddAnAudio`, adds an audio item for text-to-speech conversion, while the batch POST, `AddAudioItem`, adds audio items. To read, update or delete a single item, Kenji uses GET, PATCH or DELETE on `/phone/audios/{audioId}`, a path with no user ID in it.